**Turning shopping systems on or off changes the cached prefix**

Switching the cart, orders, policies or fulfillment system on a shopping agent rewrites part of the cached request prefix, so it has to be done as a redeploy and the next call is a cache miss. The switches are `enable_cart`, `enable_orders`, `enable_policies` and `enable_fulfillment`. Editing `domain_rules`, `domain_search_notes` or `enable_disclosures` has the same consequence, because these values also feed the static system text or tool list. In the anthropics/commerce-agents repository, all seven live on `ShoppingAgentConfig` in `shopping_agent/config.py`.